**Q: Fast mode + streaming on the Claude API: compatible, or pick one?**

Compatible. You can stream a Messages API response while fast mode is on, and streaming is actually where the benefit is easiest to see.

The reason is what fast mode speeds up. It increases output tokens per second (OTPS) by up to 2.5x compared with standard speed on supported models such as Claude Opus 5.5. When messages are streamed, text is delivered as it is generated, so a higher OTPS shows up directly as text appearing more quickly. Don't expect the stream to start sooner, since time to first token isn't what fast mode improves. Opt in by setting `speed: "fast"` on the request, and remember that fast mode carries premium pricing.